# Questions and answers: how an MCP SDK loses its tier

**Which tiers are involved?**
Model Context Protocol (MCP) SDKs are ranked Tier 1 (Fully Supported), Tier 2 (Commitment to Full Support) or Tier 3 (Experimental). Relegation means moving to a lower one.

**Does a brief test failure trigger relegation?**
The conformance rule concerns existing tests that fail continuously for 4 weeks on the SDK's latest stable release. A failure fixed sooner does not meet that condition.

**How many failing tests does it take?**
One is enough to put a Tier 1 SDK at risk of dropping to Tier 2. For a move from Tier 2 to Tier 3, more than 20% of conformance tests must be failing.

**Can an SDK with passing tests still be moved down?**
Yes. Leaving issues unaddressed for two months is a ground for relegation. A Tier 1 SDK may also be relegated for consistently not surfacing specification deprecations in the way the Tier 1 SDK Obligations require.

**Is it automatic?**
No. The SDK Working Group, which operates the tiers, decides each case and records the outcome with its rationale.

**What does an SDK owe its users once it is in Tier 3?**
That tier has no minimum pass rate or documentation, no timeline for new protocol features, and no triage or critical bug deadlines. A stable release, dependency policy and roadmap are not required either.

**Where do these rules come from, and where is the current tier shown?**
SEP-1730, a Specification Enhancement Proposal, adopted the tiers, and a Process SEP is the way to change them. The MCP SDKs page lists each SDK's present tier.